A technical writer named Olu notices that a review rule he expected on his pull request had no effect. The rule in `.claude/approvals.yml` names the `docs/` folder, and his change is inside it.

Claude Approvals separates two ideas. A rule *matches* a changed file when its `paths` list includes the file and no `"!"` item takes it out. A rule *applies* only when it matches, its `mode` is `enforce`, and its `if` condition is true or absent.

```yaml
  - purpose: "Large docs changes take two people."
    paths: ["docs/**", "!docs/drafts/**"]
    if: "pr/files_changed > 20"
    verdict: { claude: comments, seats: 2 }
```

Olu can check three things. A file under `docs/drafts/` doesn't match. With `mode: observe` in the policy, the check only shows what the rules would decide. And a three-file pull request makes the condition false, so the rule matches without applying.